Over a shaky remote connection, data engineer Priyanka sometimes sees Claude Code's screen turn garbled. She wants a repaint key that works anywhere in the app, and a list of the other app-wide keys.

These are app actions in Claude Code's `Global` context, whose bindings apply everywhere:

- `app:interrupt` (Ctrl+C) cancels the current operation.
- `app:exit` (Ctrl+D) exits Claude Code; press it twice within 800ms to confirm.
- `app:redraw` forces a terminal redraw and is unbound by default.
- `app:toggleTranscript` (Ctrl+O) toggles the verbose transcript.
- `app:openArtifact` (Ctrl+]) reopens the session's most recent artifact.

Because `app:redraw` has no default key, Priyanka assigns one in `~/.claude/keybindings.json`:

```json
{
  "bindings": [
    {
      "context": "Global",
      "bindings": { "meta+g": "app:redraw" }
    }
  ]
}
```

The `Ctrl+C` and `Ctrl+D` keys are reserved and can't be rebound.